# Design note: where to host a CMEK key

**Question.** A team on Claude Platform runs its cloud infrastructure in Europe and plans to adopt customer-managed encryption keys (CMEK). It needs to choose a key management service (KMS) and a region for the key.

**Provider.** Three services can hold the key: AWS KMS, Google Cloud KMS, and Azure Key Vault. The budget should allow for a possible charge from whichever provider is chosen.

**Why the region matters.** CMEK relies on envelope encryption. Anthropic's data keys encrypt the stored data, and the team's key wraps (encrypts) those data keys. Anthropic calls the KMS to wrap or unwrap a data key in order to write or read data, and each call goes out to the KMS and back. A little extra latency on reads and writes of stored data is possible as a result.

For Claude Platform and Claude Enterprise, Anthropic carries out all encryption operations in US regions. The options follow from that:

- **A key outside the US** is allowed, at some cost in latency.
- **A key in a lowest-latency region** keeps that cost down. The setup page for each KMS names those regions.

**What the choice does not change.** Stored data is never sent to the KMS in either case, and the key stays inside it.

**Decision.** The team has no reason to keep the key beside its other infrastructure, so it picks a region that its setup page lists as lowest latency.